# Design note: a nightly job that mirrors project tag values

**Goal.** An internal directory shows the values on several project tag keys. A nightly job reads them with List Project Tag Values in the Claude Admin API, calling `GET /v1/organizations/apps/project_tag_keys/{project_tag_key_id}/values` for each key.

**Availability.** The Admin API for project tags is a beta, and it is offered to eligible Claude Enterprise organizations. The job is deployed only for an organization that has this access.

**Credential.** The job authenticates with an Admin API key issued at the organization level. The key needs the `read:project_tags` scope, which is what this endpoint accepts.

**Configuration.** Each tag key is identified by its ID, a string placed in the `project_tag_key_id` path parameter. Since these IDs are prefixed `tkey_`, the job checks for that prefix at startup to catch a mistyped entry.

**Error handling.** On failure, the job reads `error.details.error_code` from the response body and branches on the endpoint's three specific codes:

- `tag_key_not_list`, HTTP 400. The key's `allow_any_value` is `true`. The job labels that key "any value allowed" in the directory and moves to the next one. It doesn't try to fetch an older list, because the endpoint returns this error even when the key keeps a list from before the switch.
- `cmek_key_disabled`, HTTP 400. The job logs the code and notifies an administrator.
- `sandbox_egress_restricted`, HTTP 403. This is logged and reported in the same way.

A final branch handles the general HTTP errors, which any method can return. Branching on the status alone would be too coarse, as `tag_key_not_list` and `cmek_key_disabled` share `400`.